**Two attempts merged into one row**

Ravi logs the work of background subagents for a migration tool written with the TypeScript Agent SDK. When Claude resumes a subagent, his table mixes the second stretch of work into the first, since both have the same `task_id`. The field that separates them is `run_id`, available in Agent SDK v0.3.292 or later.

A `run_id` identifies one run of a task, and a task that runs again under the same `task_id` gets a new one. The `task_started`, `task_progress`, `task_updated` and `task_notification` messages of a run all carry the same value. So does the run's entry in each `SDKBackgroundTasksChangedMessage`, and the `runId` on the origin of the user message that delivers the run's notification. These trimmed messages show one resume:

```json
{"subtype": "task_started", "task_id": "a5c2e8f41b09d7a36", "run_id": "0mubbs7i8-6f0c2d41"}
{"subtype": "task_notification", "task_id": "a5c2e8f41b09d7a36", "run_id": "0mubbs7i8-6f0c2d41", "status": "completed"}
{"subtype": "task_started", "task_id": "a5c2e8f41b09d7a36", "run_id": "0mubc18m1-b7719e05"}
```